**After unpausing on Compose I figure I have a full hour to grab stale workspaces, since cleanup is hourly. Safe bet?**

No. In self-hosted Claude Managed Agents on Docker Compose, the check for idle `/workspace` volumes runs hourly or at a restart. The first check after you unpause can delete any volume that is past the idle limit, and that check may be close, or a restart may trigger it. The limit comes from `CMA_SANDBOX_WORKSPACE_KEEP` in `.env` and defaults to 7 days.

Act before the unpause instead. Copy the files, or reset idle time: as an administrator, wait until the agent is `paused`, send an update session request with no changes to each idle or `paused` session, and unpause right after.